**Decision guide: when explicit `cache_control` markers beat automatic caching**

Claude API prompt caching offers two ways to set a breakpoint, the position up to which a prompt prefix is cached. Automatic caching uses a request-level `cache_control` field and follows the last cacheable block. Explicit caching attaches `cache_control` to chosen content blocks. Start from automatic caching for an ordinary multi-turn conversation, since it needs no marker bookkeeping, and then ask these questions.

**Does the prompt end in content that is unique to each request?** Retrieved rows, per-request context and one-off questions all count. The automatic breakpoint would sit after that tail, and each request would pay the cache write premium for bytes that no later request reads. Put an explicit marker where the shared portion ends.

**Do parts of the prompt change on different schedules?** Tools may never change, context may change daily, and the conversation changes every turn. Automatic caching supplies exactly one breakpoint, so several stability boundaries call for explicit markers.

**Do blocks need different lifetimes?** A 1-hour TTL (time to live) on one block and a 5-minute TTL on another requires explicit markers. Order matters: any 1-hour entry has to come ahead of every 5-minute entry.

**Can one turn append more than 20 positions?** The cache has a 20-block lookback window for finding the previous entry, and a larger turn can miss it. When counting, treat a run of consecutive `tool_use` blocks as one position and a run of `tool_result` blocks as one position.

**Is automatic caching available on the target model and platform?** If it is not, the request-level field is rejected, and explicit markers are the only option.